**Runway and the problem of direction**

Runway builds foundational AI for how the world creates, with products for creative teams, developers and robotics. Anthropic's case study on the company reports that more than 70M people and 95% of the Fortune 100 use Runway to make video, images and audio. They draw on more than 80 generative media models, Runway's own among them, in the Runway app or through its API and MCP.

A single media model could already give Runway's customers a strong shot, but it could not give them a finished piece. A brand, agency or creator producing a 30-second spot with AI worked across five or six tools: a language model wrote the script, an image model made keyframes, a video model produced each shot, audio models supplied voice and music, and an editor cut it all together. Many handoffs between these tools were manual and lost context. Characters drifted, aspect ratios broke, and voiceovers stopped matching the cut.

The missing piece was direction, meaning knowledge of which model suits each shot, how to prompt it and how to hold continuity across all of them. Only a few creative experts had that knowledge. Anthony Maggio, Chief Product Officer at Runway, put it this way: "Media models improved so much that the hard part stopped being 'can the model make this shot' and became 'can anyone direct ten models to make one coherent piece.'"

Two core products, Runway Agent and Runway Ads, respond to this problem. Both rest on a system that uses the expertise of Runway's creative experts to choose the right model and prompt for every shot, with Claude as the reasoning layer. Runway Agent directs 60+ media models from one conversation and takes customers from a brief to a finished creative asset in hours instead of days.